With AWS access keys, a session token and a region, an organization can register an OpenTelemetry collector by signing the request with SigV4 for the service `aws-external-anthropic`. Besides the signature, the call sends `x-amz-security-token`, `anthropic-workspace-id` and `anthropic-version: 2026-10-21`.

```bash
curl https://aws-external-anthropic.$AWS_REGION.api.aws/v1/organizations/telemetry_destinations \
    --aws-sigv4 "aws:amz:$AWS_REGION:aws-external-anthropic" \
    --user "$AWS_ACCESS_KEY_ID:$AWS_SECRET_ACCESS_KEY" \
    -H 'Content-Type: application/json' \
    -H 'anthropic-version: 2026-10-21' \
    -H "x-amz-security-token: $AWS_SESSION_TOKEN" \
    -H "anthropic-workspace-id: $ANTHROPIC_AWS_WORKSPACE_ID" \
    -d '{"endpoint_url": "https://gateway.example.com", "workspaces": {"type": "all"}}'
```

That is how a telemetry destination (beta) gets created on Claude Platform on AWS.